Someone who wants Claude Code to stop updating itself in the background, yet still wants to upgrade by hand with `claude update`, should set `DISABLE_AUTOUPDATER` to `1`. That variable affects only the automatic path. When the goal is to prevent automatic and manual updates alike, the variable to use is `DISABLE_UPDATES` instead. With only the background updater switched off, this command keeps working:

```bash
claude update
```